A small file can be read whole, while a large one is better summarized, and the right choice is unknown until the size is looked up. Claude can settle this inside a single Python script that runs in the code execution container:

```python
file_info = json.loads(await get_file_info({"path": path}))
if file_info["size"] < 10000:
    content = await read_full_file({"path": path})
else:
    content = await read_file_summary({"path": path})
```

The first tool's result is parsed with `json.loads`, and an ordinary `if` statement decides which tool runs second. This is conditional tool selection in the Claude API's programmatic tool calling, a feature that needs code execution version `code_execution_20260120` or newer.